After repeated `529` overloaded errors from the API, the wait between Claude Code's retries stops growing at 32000 milliseconds by default. A higher cap keeps the later attempts moving further apart. The cap may be a plain-digit whole number from 32000 up to 300000; anything else reads as if nothing were set. Going beyond 64000 needs Claude Code v2.1.323 or newer. The environment variable, available since v2.1.296, is `CLAUDE_CODE_OVERLOADED_RETRY_MAX_DELAY_MS`.

```json
{
  "env": {
    "CLAUDE_CODE_OVERLOADED_RETRY_MAX_DELAY_MS": "120000"
  }
}
```